`run_sheet_format.md` is a reference file of the payroll-prep skill, one of the skills in Anthropic's Small Business plugin. It is kept in the anthropics/knowledge-work-plugins GitHub repository at `small-business/skills/payroll-prep/reference/run_sheet_format.md`. The file defines the payroll run sheet, which it describes in one line: "What the owner looks at before saying yes." The run sheet is the summary of a payroll run that a small business owner reviews before approving it, and the file specifies how that summary is laid out.